**Q: If my database goes down mid-conversation and the Agent SDK can't write to my session store, does the agent stop? I'm on TypeScript.**

No, the conversation carries on. In the Claude Agent SDK, `append()` is the `SessionStore` method that writes transcript entries to your backend. When it fails, the failure is logged and surfaced as an error message in the stream, and it never blocks the conversation.

That behavior has a cost. The store mirrors the transcript, and a failed write can leave a gap in that mirror while the agent appears to work normally. In production, monitor for these errors so that such gaps don't go unnoticed. This applies to any adapter, including the reference S3, Redis and Postgres ones.